The Data Note gives provenance for the prep doc built by the pre-meeting skill of Anthropic's Claude for Financial Advisors plugin. It lists the data sources and their as-of dates, the total the figures are computed on with the positions it excludes, and the household's reference, named once in the form that every figure carrying one reuses. The saved portfolio the analytics ran on is named only if they ran, and the research read's Sources lines appear only if research ran. A fee-basis line is added only when a read carrying the analytics platform's own advisory-fee assumption is included.